A municipal transit app logs which class of service handled each rider question, and its developer wants a config check that flags models where tier selection isn't supported. She first assumed that every Claude model qualified.

Service tiers, which include the prioritized Priority Tier, cover select models only. Through the Messages API on the Claude API, the supported models are Claude Fable 5, Claude Opus 4.8, Claude Opus 4.7, Claude Opus 4.6, Claude Opus 4.5, Claude Sonnet 4.6, and Claude Haiku 4.5. Her Python allowlist of model IDs:

```python
SERVICE_TIER_MODELS = {
    "claude-fable-5",
    "claude-opus-4-8",
    "claude-opus-4-7",
    "claude-opus-4-6",
    "claude-opus-4-5-20251101",
    "claude-sonnet-4-6",
    "claude-haiku-4-5-20251001",
}
```

Appearing on this list does not give a request priority. Priority Tier also needs an existing commitment, which names one model version and is no longer sold. Service tiers are legacy and are unavailable in Managed Agents.